**From a Summary row to the edit behind it**

While reviewing hill-climbing results for a Claude-powered app, a developer may want to know which edit produced a given variant. With the full report viewer, the way there is to click the variant's row in Summary. The round's saved diff, `vN/change.patch` (for round 2, `v2/change.patch`), is then displayed in the diff drawer.